**Planning a rollback before setting a marketplace default**

An undo step that restores "no default at all" cannot be written for an organization's plugin marketplace in Claude Enterprise. After the first default installation setting is stored, a default always remains and `null` cannot be written back, in the Plugins API just as in claude.ai. A rollback therefore has to write another value. This Python SDK call does that through `update`, whose single, mandatory field is `default_installation_preference`:

```python
client = anthropic.Anthropic()

marketplace = client.organization.plugin_marketplaces.update(
    "marketplace_01Lp8uM5qS1yG6tV3aW4kQ7r",
    default_installation_preference="not_available",
)
print(marketplace.default_installation_preference)
```